**/material-contract-schedule and /cold-start-interview**

`/material-contract-schedule` is a skill in the Corporate Legal plugin for Claude Cowork. It builds the material contracts disclosure schedule from diligence findings, applying the purchase agreement's Material Contract definition and formatting the result per the agreement's schedule format. The same plugin includes `/cold-start-interview`, which runs a house cold-start interview covering the request list and prior memo, with a per-deal pass for deal-specific context.